A tutoring app in TypeScript knows which conversation each student question belongs to and wants that ID attached to the traced Claude call. In the Anthropic TypeScript SDK the ID stays outside the object that holds `model`, `max_tokens` and `messages`, and follows it as a separate request-options argument. Within those options, the `openTelemetry` object carries the string under `conversationId`, and it applies to that single call.

```typescript
const params = {
  model: "claude-opus-5-6",
  max_tokens: 1024,
  messages: [{ role: "user" as const, content: "Explain fractions" }],
};

await client.messages.create(params, { openTelemetry: { conversationId: "conv_42" } });
```